**Questions and answers: why Claude for Legal dashboards are plain**

*Where do the design rules come from?*
They are in `references/dashboard-template.md`, a file in Anthropic's claude-for-legal GitHub repository that the "Dashboard offer" guardrail references. One group of rules is headed "Keep it boring."

*What is a dashboard supposed to achieve?*
The template locates a dashboard's value in how fast it can be understood, and not in visual polish. It asks for simplicity and consistency on that basis.

*Can the layout change to suit the matter?*
No. The template says "No clever layouts." A dashboard opens with one line giving its title, generation time and coverage. The summary stats come next, followed by the reviewer note (the block of safety metadata), the chart or charts, the table, and finally a "What next?" decision tree whose options match those of the text output. Identical layouts mean that a reader always knows where to look.

*Which colors are allowed?*
Severity uses red, orange, yellow and green. Gray is for neutral content and blue is for status. The palette ends there.

*Why are animations, frameworks and external fonts excluded?*
The template bans all three with a single explanation: "A dashboard that breaks offline is a dashboard that breaks."

*Does the plain approach account for people who never open a browser?*
It does. The template says the markdown version matters because some users work in a terminal. In Claude Code, a markdown version with Unicode block bars for the summary stats is produced alongside the HTML file, so those users can still see the shape of the counts.